A brewery's recipe-scaling agent on Claude Opus 5.6 produces long reasoning before it checks hop inventory through a tool. Since that reasoning is resent on the next call, the developer writes a helper that tags it for reuse, and leaves it out of the token budget.

Both steps are mistaken. Prompt caching on the Claude API uses the `cache_control` marker, and that marker cannot be placed on a thinking block, the content block that holds Claude's reasoning. The helper is also unnecessary: thinking blocks passed back alongside tool results are cached as part of the request content, and this happens even without explicit `cache_control` markers.

The budget does need them. When thinking blocks are read from cache, they count as input tokens in the usage metrics, so the agent's cost calculation and token budgeting should include the reasoning that it passes back.